**Q: Minimum OpenSSH version for `sshClientPath`? Mixed fleet, includes Windows.**

OpenSSH 7.6 or newer. `sshClientPath` is the Claude Desktop on 3P key (since version 1.46388.1) that names the `ssh` program the app runs for SSH sessions in Code, and that version floor applies to whatever program you name.

Windows adds two conditions. The path must point to an `.exe`, and Windows normally needs Microsoft OpenSSH 9.4 or newer. Without that client, the app's built-in SSH library makes the connection, provided `sshTransport` is unset or set to `auto`. `sshTransport` is the key that chooses the connection engine, and its values are `auto`, `system-openssh` and `builtin`.